**The "review every changed file and write one summary" workflow pattern**

"Review every changed file and write one summary" is a pull request review pattern for Claude Code dynamic workflows. A dynamic workflow is a script Claude writes that orchestrates many subagents. Here it runs one reviewer for each changed file, then hands all the findings to a single agent that ranks them and removes duplicates. An example prompt:

```text
use a workflow to review every file changed in this PR for correctness issues, then merge the per-file findings into one ranked summary
```